**Oops: I deleted `api.wif.tunnelId`, forgot to add `tunnel.id`, and upgraded our MCP tunnel chart from 1.x. Did I break anything?**

That omission is harmless. Chart 2.0.0 of Anthropic's Helm chart for MCP tunnels (research preview on Claude Platform) moves the tunnel ID from `api.wif.tunnelId` to `tunnel.id`, but an unset `tunnel.id` is safe. When the setup component runs again, it reuses the tunnel ID already stored in the `mcp-tunnel` Secret and never creates a second tunnel.

Add the `tnl_...` value under `tunnel.id` anyway, so that `values.yaml` accurately records which tunnel the release uses. While you're there, confirm the other part of the migration: the federation rule's scope in the Claude Console should change from `org:manage_tunnels` to `workspace:manage_tunnels`.